How long is the day's call list, and what happens when leads can't be told apart? In Anthropic's Small Business plugin, the list holds exactly the number requested through `--n`, provided that many leads exist, and pipeline size makes no difference. Between tied leads, one with an unanswered inbound signal is preferred. When the scores from `lead-triage` come back flat, the owner sees its CRM-fact ladder order and is told about the switch. This selection logic is step two of the `call-list` skill.